**We're shipping one app that can reach Claude Haiku 4.5 through the Claude API, Bedrock or Google Cloud, depending on the customer. Can a single model string cover all three?**

No, the dated ID is spelled differently on each:

| Platform | Claude Haiku 4.5 ID |
|---|---|
| Claude API | `claude-haiku-4-5-20251001` |
| Claude Models on Google Cloud (Google managed) | `claude-haiku-4-5@20251001` |
| Amazon Bedrock (`bedrock-runtime`) | `anthropic.claude-haiku-4-5-20251001-v1:0` |

The Bedrock string needs one more piece before you can call the model: an inference profile prefix, such as `global.` or `us.`, placed in front of the ID.

Check which Google Cloud offering the customer uses as well. The `@` before the date applies to the Google managed one, whereas Claude Models on Google Cloud (Anthropic managed) follows the Claude API format.